Two circular slots appear at the bottom of the iOS Lock Screen while it is being customized. An empty area on either of them is where a shortcut to the Claude for iOS app goes, on iOS 18 and above. After clicking that empty area, the user scrolls to find and add the item named "Open Claude", which then occupies the chosen slot.